**Combining several settings in one Claude Code skill**

One skill in Claude Code can carry a command name, a description, a block on automatic invocation by Claude, and a list of tools Claude may temporarily use without asking permission once the skill is invoked. That takes four YAML lines at the top of `SKILL.md`, enclosed by `---` markers, with Markdown instructions below. Here the four settings are filled in for a skill called `my-skill`:

```yaml
---
name: my-skill
description: What this skill does
disable-model-invocation: true
allowed-tools: Read Grep
---

Your skill instructions here...
```